Smart Embed is one of the integration surfaces for Zoom Phone. According to the phone reference in the partner-built Zoom plugin for Claude (anthropics/knowledge-work-plugins), recent Developer Forum questions about it commonly describe three problems. Smart Embed shows a login that never completes. The widget loads, but outbound or inbound calling does not work. And `zp-make-call` or search-and-match behavior is inconsistent. The reference files these under "Smart Embed Sign-In or Calling Fails".